**Running classifiers that don't decide a rule, and their cost**

Sometimes a classifier should run on a pull request while its answer has no effect on a rule. In Claude Approvals, that is done by naming it in the rule's `advisory` list in `.claude/approvals.yml`, for example `advisory: [claude/code_review, repo/change_risk]`. These runs can carry charges. A `repo/` classifier such as `repo/change_risk` is billed for every run. Turning Code Review off, or setting it to review less often, does not necessarily stop charges for `claude/code_review`, which can bill a review on every push.